**We turned on automatic resumes for our Go message threads, and now the API rejects the resumed requests. Our middleware stamps the current time into the system prompt. Related?**

Very likely. With `betaresumption.WithResumes` or `ResumeIf` set on the Anthropic Go SDK client, a message thread (beta, conversation kept on the server) resumes turns that stopped early by itself, so you don't have to send an empty `Send`. Middleware runs again on each of those resumes. Your middleware therefore writes a new timestamp into `System` every time, and the API rejects most body edits that differ from one request to the next. A timestamp in `System` is exactly that kind of edit. Change the middleware so it no longer makes body edits that vary per request.